`/clear` is the Claude Code command for starting over completely.

```
/clear
```

Running it removes everything from the context, which is Claude's working memory of messages, files read, tool calls and their results. Claude then begins from scratch with no memory of the previous session. This differs from `/compact`, which summarizes the conversation so that a memory of earlier work is kept. After `/clear`, no such summary remains.